**A stopped thread reports `requires_action`, not the stop's reason**

After a turn stops in Claude Managed Agents with async tools (beta header `managed-agents-2026-04-01`), the thread doesn't idle while its scripts still work. Absent a message, it idles when every script is either over or in need of an answer; errors arising as a thread starts to run again follow a different rule. Reasons that belong to the stop, like `retries_exhausted` or `budget_reached`, appear when all scripts are gone. A call still waiting for your answer replaces that reason with `requires_action`.